**Besides our own engineers, who is allowed to show up as a caller of our EFS encryption key?**

Only one outside identity belongs there: the one named on the setup page for your key's service. This holds for a customer-managed key, meaning a key you create in your own key management service and register with Anthropic, used with Enterprise Frontier Safeguards (EFS, in beta on Claude Platform).

In AWS CloudTrail, that identity has two marks:

```
userIdentity.accountId    915198916910
userIdentity.principalId  ends in :anthropic-cmek
```

Those two values describe AWS CloudTrail; for another key service, compare against the identity on that service's setup page. Anthropic's calls appear once the key takes effect. If the log shows a caller that's neither your team nor this identity, contact your Anthropic account team.